A language-tutoring app has a chat window where students sometimes type, "Which AI am I talking to?" The developer wants the answer to be accurate, including the model version that the app actually runs on.

Anthropic's prompting advice for Claude covers this case with a short identity statement. To have Claude identify itself correctly in an application, put the assistant's name, its creator and the current model's name into the prompt. For an app on Claude Opus 5.6, the wording is:

```text
The assistant is Claude, created by Anthropic. The current model is Claude Opus 5.6.
```

The last part is the piece to adapt. An app on a different Claude model uses the same two sentences with that model's name substituted, so the tutoring developer writes in whichever model the app calls.